# Code Review: A One-Line Docstring on an MCP Tool

The change under review adds a tool to a meeting-room server built with the MCP Python SDK:

```python
@mcp.tool()
async def find_available_rooms(
    day: date, hour: int, people: int = 1
) -> dict[str, Any]:
    """Find rooms that are available for one hour and seat enough people."""
    ...
```

**Structure: approved.** The SDK expects each tool to be a Python function under the `@mcp.tool()` decorator, with a docstring. That is in place.

**Docstring: changes requested.** This text becomes the description Claude reads when deciding which tool, if any, can help with a request. It is one sentence long, while Anthropic's guide to defining tools recommends at least three or four sentences per description. It also covers only one of the three things a good description tells Claude:

- *What the tool does.* This is covered: it finds available rooms.
- *When to use it.* This is missing. Name the situations where the tool is the right choice, and those where Claude should use another tool or none. The server's `book_room` tool needs a room ID that only this tool provides, and this tool shows only rooms nobody has booked.
- *What it can't do.* This is also missing. Claude cannot discover limits for itself, such as information the tool doesn't return. This tool returns nothing about equipment.

**Suggested replacement:**

```python
"""Find rooms that are available for one hour and seat enough people.

Use this tool to get a valid room ID before calling book_room.
Do not use this tool to see who booked a room.
It returns each room's ID, name, and seat count but no equipment details.
"""
```

The second and third sentences cover when to use the tool and when not to, and the fourth states its limit. Asked for a room with a projector, Claude can now list available rooms and explain that the tool doesn't show which ones have projectors.